**Total beginner here. I've never sent a request to Claude from code. Does the Claude Academy Bedrock course start from the basics, or will I be lost?**

It starts from the basics. In Claude with Amazon Bedrock, the section that follows the course introduction is "Working with the API", and its first two lessons are on accessing the API and making a request. From there it teaches multi-turn conversations, system prompts, temperature and streaming. The last two lessons cover controlling model output and structured data.

That makes eight lessons, followed by a quiz on working with the API. Prompt evaluations, tool use and the other later topics come only after this section, so you meet the fundamentals of calling Claude first.